Any cross-border transfer that depends on an adequacy decision should be checked against the adequacy list that the EU Commission currently maintains. Alongside that instruction come two start dates: October 2023, since when the UK-US Data Bridge has been in force, and September 2024, since when the Swiss-US Data Privacy Framework (DPF) has been in force. These entries, current as of May 2026, belong to the Privacy Currency Watch in the privacy-legal plugin of Anthropic's claude-for-legal repository.